**Can one skill run on a particular Claude model?**

*I've written several Agent Skills for Claude Code and want to choose the model for one of them. Is there a setting per skill?*

There is: the `model` field in the skill's SKILL.md frontmatter, the YAML block at the top of the file. It specifies which Claude model to use for that skill:

```yaml
model: sonnet
```

You can leave it out, because only `name` and `description` are required. Note where the field comes from, too. The agent skills open standard defines the core frontmatter fields, and `model` is one of the few that Claude Code adds itself.